# Troubleshooting: a Claude Code plugin isn't in the state you expect

**The repository's `.claude/settings.json` enables the plugin, but Claude Code reports that it isn't installed.**
A teammate installed it at project scope, which enables a plugin for everyone in the repository through a committed entry. That commit doesn't download the plugin to your machine. Run the install yourself, once for each clone:

```bash
claude plugin install <name>@<marketplace> --scope project
```

**`claude plugin install` finished, but your open session doesn't have the plugin.**
A shell install still has to be loaded. Run `/reload-plugins` in the open session, or start a new session.

**The plugin is installed but turned off.**
Its author may have used the `defaultEnabled` field to make it start off. Such a plugin stays off until you turn it on, either with `claude plugin enable <name>` in your shell or from the **Installed** tab of `/plugin` in a session.

**Your setting seems to be ignored.**
The same plugin may be set at another scope. The local setting in `.claude/settings.local.json` overrides the project setting in `.claude/settings.json`, and the project setting overrides the user setting in `~/.claude/settings.json`. Check whether a higher-priority file mentions the plugin.

**`claude plugin list` shows an ID of the form `<name>@synced` that you never installed here.**
That plugin was synced from your claude.ai account, where you or your organization turned it on. It also appears in `/plugin`. You can turn it off at your own scope, unless your organization requires it.